**Native bridge and drift check compared: parts 4 and 5 of the Zoom Virtual Agent runbook**

The Zoom plugin for Claude, in the partner-built folder of Anthropic's anthropics/knowledge-work-plugins repository, ends its Virtual Agent runbook with two parts that ask different questions. Part 4, the native bridge, concerns how an Android or iOS app connects to the SDK. Part 5, the drift check, concerns inconsistent naming and a command path that the runbook regards as outdated.

| | Part 4: native bridge | Part 5: drift check |
|---|---|---|
| Scope | Android and iOS | Docs, samples and a legacy path |
| Main action | Inject `window.zoomCampaignSdk.native` on readiness | Validate docs naming against sample naming |
| Names involved | Callbacks `exitHandler`, `commonHandler`, `support_handoff` | `Virtual Agent` in docs; `Virtual Assistant` or `LiveSDK` in samples |
| Link handling | Verify that a URL policy for `target="_blank"` and `window.open` is implemented | Treat the `openURL` command path as legacy/deprecated |

The three callbacks in part 4 all need to be wired, and the injection of `window.zoomCampaignSdk.native` is tied to readiness. Part 5 instead asks the developer to reconcile vocabulary: a sample may say `Virtual Assistant` or `LiveSDK` where the docs say `Virtual Agent`.

Both parts mention `window.open`. The drift check names it, along with DOM links, as the preferred choice over `openURL`. The native bridge step lists it, along with `target="_blank"` links, as something the mobile app's URL policy must cover. A team moving an Android or iOS integration off `openURL` therefore has an item to verify in each part.